No answer from the public library's chat helper should go out without a catalog search first, so its developer makes the search function mandatory on every turn. After she redirects the OpenAI SDK code to Claude, the model she picked rejects the request with a 400 error.

The field involved is `tool_choice`, which controls whether a tool call is forced. Through Claude's OpenAI SDK compatibility layer, forcing a call returns a 400 error on some models. Both forcing forms are affected: the value `"required"` and a named function. Switching from one to the other therefore won't help on those models.

The value to send is `"auto"`. She changes `tool_choice` to `"auto"` and keeps the search function in the request. Since only some models reject forced calls, this is worth checking for each Claude model she evaluates.